**Does `/btw` remember my earlier `/btw` questions?**

In the terminal, for a local Claude Code session, it does, up to a limit. `/btw` asks a side question that stays out of the conversation history, and its answer shows in a dismissible overlay. When Claude answers there, it sees your newest 20 `/btw` exchanges in addition to the main conversation. A new side question can therefore refer back to an answer you got from a recent one.

Those exchanges remain visible to Claude until you clear them or exit Claude Code. In the overlay, the `x` key clears the list of earlier `/btw` exchanges.